**If I have a list of comments to moderate with Claude, I still have to loop and make one API call per comment, right?**

No, a single Claude API call can moderate the entire batch. In Python, a function such as `batch_moderate_messages(messages, unsafe_categories)` builds one prompt that holds two things: the messages to evaluate and the unsafe content categories, meaning the kinds of content you want flagged (Hate or Violent Crimes, for example). It then sends that prompt once with the Python SDK:

```python
response = client.messages.create(
    model="claude-haiku-4-5-20251001",
    max_tokens=2048,
    messages=[{"role": "user", "content": assessment_prompt}],
)
```

Here `assessment_prompt` is the combined prompt string. All the comments travel inside that one user turn. This pattern suits situations where real-time moderation isn't necessary and you want to reduce costs.